`$client->messages->create()` sends a Messages API request to Claude in the Anthropic PHP SDK. The client is an instance of `Anthropic\Client`, made with `new Client()`. The method is called with named arguments: `model` receives a constant from `Anthropic\Messages\Model`, `maxTokens` is spelled in camelCase, and `messages` is an array of entries with `role` and `content` keys.

```php
use Anthropic\Client;
use Anthropic\Messages\Model;

$client = new Client();

$message = $client->messages->create(
    model: Model::CLAUDE_OPUS_5_6,
    maxTokens: 1000,
    messages: [['role' => 'user', 'content' => 'What is wind power?']],
);
```